While a warehouse inventory audit runs in the background, the operations manager types another question to the assistant. The audit finishes at the same moment, and the developer has to decide how to order its outcome and the manager's text in the next request.

This app uses async tools on a message thread, the Messages API beta (header `message-threads-2026-08-12`) where the server holds the conversation and a continue request sends only what is new. The audit's outcome is a late result: the result of an async tool call, delivered on a later request.

Two placement rules apply on a thread. The late result belongs in the first message of the continue request, the one sent with `"thread": {"type": "continue", "previous_message_id": "<previous response id>"}`. Inside that message, it comes ahead of any text. The audit result therefore leads, and the manager's question follows it.